# Kickoff agenda: three decisions to settle before writing an async tool loop

A team plans a billing assistant whose payment batch tool runs for minutes. It intends to use async tools, the Claude feature in which a slow tool call is answered right away and its outcome is delivered later. These items come before implementation.

**Item 1: who runs the loop?** There are two homes for the feature. On the Messages API, the application operates the tool loop. In Claude Managed Agents, Anthropic operates it. The remaining items assume the Messages API.

**Item 2: how will tool output be handled safely?** This belongs on the kickoff agenda because it should be understood before building starts. Two conditions make it relevant: a tool returns text that the team doesn't control, or a tool takes a risky step. Risky steps, with deploys and payments as the typical cases, are where it matters most. The payment batch is such a step, and any text that comes back from an external system meets the other condition.

**Item 3: message thread or no thread?** The choice determines retention.

- Async tools are eligible for zero data retention (ZDR), though restrictions apply to Covered Models.
- Used without a message thread, they introduce no storage of their own.
- Message threads are not ZDR eligible. On a thread, the thread's retention covers the full conversation, and a payment call that is still running is covered along with everything else.

The meeting notes should record an owner and an answer for each item.